A product manager at a fitness app reads user complaints daily and often knows what small change would help, yet each one waits for an engineer to have time. She is curious whether people in her role anywhere get such fixes moving themselves.

Anthropic says this happens on its Claude Code team, which runs Claude Ship on many of its own pull requests. Claude Ship is Anthropic's product for reviewing, fixing, and approving pull requests. According to Anthropic's November 23, 2026 announcement, one of the biggest changes is who can act on customer feedback.

In Anthropic's example, a product manager reads a piece of feedback, talks through ideas and tradeoffs with Claude Tag, and has it open a pull request. The manager then moves on to the next thing while Claude Ship takes the request through review, fixes, and an approval decision.